Last year a platform engineer for a fitness-coaching service created an `ant` CLI profile named `admin` while testing against a different address. Today she signs in again under that name to manage the organization's workspaces with Terraform and assumes the new address replaced the old one.

It didn't: an existing `ant` profile keeps the base URL of its first login. So after the `org:admin` login that organization resources need in the Anthropic Terraform provider (`anthropics/anthropic`, in beta) on the Claude API, she sets the base URL explicitly with a second command:

```bash
ant auth login --profile admin --scope org:admin --base-url https://api.anthropic.com
ant profile set base_url https://api.anthropic.com --profile admin
```

The first line works only for an organization admin. The second points the existing profile at `https://api.anthropic.com`.